Turning a Zoom Video SDK raw capture into an MP4 file takes a single command once the frame size and format are known. For 1280×720 YUV420 frames saved as `video.yuv`, the input options state what the headerless file cannot, `-c:v libx264` selects the video encoder, and the result is written to `output.mp4`. The partner-built Zoom plugin in anthropics/knowledge-work-plugins gives this as an FFmpeg call:

```cmd
ffmpeg -video_size 1280x720 -pixel_format yuv420p -framerate 30 -f rawvideo -i video.yuv -c:v libx264 output.mp4
```